The Claude Code extension for VS Code shares editor context with Claude by default. When you send a question from the chat panel, Claude sees which file you have open and whatever text you have selected. Its view is not limited to that file, because it can also search and read the rest of your project to work out an answer.